**No thinking block in the response, although thinking was enabled**

A reply from Claude Sonnet 5.5 can arrive with no thinking at all even though the Messages API request turned thinking on. This can happen when the request is easy and the effort level is one of the lower ones. To have reasoning to examine in its small tool-use examples, the Claude Cookbook notebook on extended thinking with tool use raises the level in Python, and there the blocks appear reliably:

```python
EFFORT = "xhigh"
# passed as output_config={"effort": EFFORT}
```

The skipping is a property of adaptive thinking, the mode set by `thinking={"type": "adaptive"}`.